### Client-side or server-side removal of thinking blocks

*We reinsert recent turns after the `compaction` block (Messages API, threshold compaction beta). What are my options for the thinking blocks inside them?*

You have two. One is to do it in your own code: filter the `thinking` and `redacted_thinking` blocks out of the assistant turn before placing it after the summary. The other is to let the API discard them: set `prefix_mismatch_behavior` to `"drop_block"` in your thinking block binding settings and send the `thinking-binding-controls-2026-08-01` beta header. That second route has a condition on Claude Sonnet 5.5 and Claude Haiku 5.5, where it works only with `thinking: {"type": "adaptive"}`. Either way, the goal is to keep those blocks from failing the prefix check on models with preserved thinking, which can cause a 400 error.